**Q: On Haiku 4.5 I controlled reasoning with `budget_tokens`. What's the equivalent for Claude Haiku 5.5, and how do I read what it thought?**

Remove `budget_tokens`: manual extended thinking can return a 400 error on Claude Haiku 5.5, which was released on October 7, 2026. The model supports adaptive thinking together with the effort parameter, so look there instead. Adaptive thinking is on by default and needs no opt-in.

That default affects parsing. A Claude Haiku 5.5 response can begin with `thinking` blocks, so code shouldn't assume the first block is the answer. The text of those blocks is omitted unless your request sets `thinking.display` to `"summarized"`.